**Q: Is there a list of what a Console Admin API key still can't do after the sensitive-actions switch is on?**

Yes, and it has three items. In a Claude Console organization, turning on **Allow API keys to perform sensitive actions** leaves these Admin API operations out of reach for a Console Admin API key:

- setting a workspace's External Storage or human review
- adding, changing or deleting an OpenTelemetry destination, or changing which workspaces it covers
- sending the `data_controls` requests

The key is refused because it doesn't belong to a user or a service account. Send an access token for these three groups. When a tool accepts nothing but an API key, give it a personal key or service account key that's scoped to the organization, and remember that the setting also empowers anyone who finds a leaked key.